Every reply from a bike-sharing company's tool code currently begins with a prefix such as "PENDING:" or "ERROR:" so that Claude can tell unfinished work from broken work. With async tools on the Claude Messages API, where a slow tool runs in the background and reports later, the `tool_result` block carries a `status` field for this. Anthropic's Python async tool loop example uses it in three ways. When background work has started, the result has `"status": "running"`. When the input is invalid or the work raised an error, it has `"status": "failed"`. A successful final result has no `status` at all:

```python
{
    "type": "tool_result",
    "tool_use_id": tool_use_id,
    "content": future.result(),
}
```

Here `future` is the finished background job. The loop that sends these blocks calls the Messages API itself, because the SDK's tool runner doesn't support async tools.